**Keeping the built-in auto mode classifier in Claude Code**

Someone who runs Claude Code with telemetry or feature flags turned off, or behind an LLM gateway in that state, may see auto mode ask about a call or deny it. From version 2.1.319, that is what happens to any call the server is unable to check, because the fallback to the built-in classifier was removed for this case. The change left Bedrock, Vertex and Foundry as they were. The setting that retains the built-in classifier is `CLAUDE_CODE_AUTO_MODE_SERVER=0`.